Reading an organization's settings through the Claude Compliance API takes no dedicated settings scope. The permission that covers the other organization endpoints, `read:compliance_org_data`, covers this read too, and `read:org_audit` (a read-only audit scope) works as well. An integration whose key has `read:compliance_org_data` needs no migration now that `read:compliance_org_settings` is retired, and it can keep calling `GET /v1/compliance/organizations/{organization_id}/settings`.